A school-software vendor is documenting every outbound call that its product makes. One component has Claude click through library catalog websites to check whether books are in stock, and the developer wants to record exactly which call the published data handling status describes.

That component uses the browser use tool, which lets Claude operate pages in a browser the vendor runs. Its data handling status applies to one endpoint: `/v1/messages`, the Messages API, used with the `browser` toolset. In a request, that toolset is this entry in `tools`:

```json
{"type": "browser_toolset_20260801"}
```

For such calls the status has two parts. Zero data retention: eligible, with restrictions applying to Covered Models. HIPAA: not eligible, although requests that include the tool are not blocked. The developer records both against `/v1/messages` with the `browser` toolset.